**As I understand it, a 401 from the Claude API in the browser can only mean a bad key, as long as `dangerouslyAllowBrowser` is on. Correct?**

There is another possible cause. Setting `dangerouslyAllowBrowser` to `true` enables browser support in the Anthropic TypeScript SDK, but it doesn't override your organization or workspace settings. Some of those settings block requests that come from a browser, and zero data retention (ZDR) is one example. A request blocked this way fails with a 401 error even though the client option is on, so check those settings as well as the key. The recommended design is to call the Claude API from your own back end, because a credential in webpage code can be copied by anyone who opens the page.